Usage & Cost Reports carries a legacy label on Claude Platform. The feature is served by two endpoints, `usage_report` and `cost_report`. The SDKs do not include them, which makes the endpoints curl-only. Check `https://platform.claude.com/docs/en/manage-claude/usage-cost-api.md` to learn which platforms offer these reports before relying on them.